Four bug reports land on a ski rental shop's chat assistant in one week: a half-finished sizing guide, a snow-report search that stalled, an inventory lookup that never ran, and a request Claude declined. The code treated every reply as finished.

Each successful Claude Messages API response includes `stop_reason`, which says why Claude stopped generating. Checking it should be routine in all response-handling code, because the values call for different actions:

- `max_tokens`: the reply hit your limit, so raise `max_tokens` or continue the response.
- `pause_turn`: a server-tool loop reached its iteration limit, so send the assistant content back.
- `tool_use`: run the tool and return the result.
- `refusal`: read `stop_details`; retrying on a fallback model usually gets a response.

`end_turn` marks a natural finish. Requests that enable Resumable Messages (beta) follow that feature's own steps for those four values.